Two workflows in the Claude for Manufacturing plugin pass through the same skill at step 2. One runs from inspection to CAPA (corrective and preventive action): numbered Chain 2, it begins with `ncr-writeup` and ends with an 8D report plus a redacted pack for the customer. The other, Chain 5, runs from a supplier escape to an alternate source and needs a flag to set off `supplier-quote-request`. The skill that takes over from `ncr-writeup` and emits that flag is `root-cause-capa`.